A chat widget for a camping gear outfitter draws a new bubble for each API request, so one customer question produces a stack of replies. The designer asks whether those are separate answers or one.

They are one. On the Claude API, the multiple requests in a tool loop together form a single assistant turn. Anthropic's inventory agent example, written with the Python SDK for claude-opus-5-6 with adaptive thinking, takes three requests. The first ends with a call for product MUG-7, the second with a call for supplier SUP-2, and the third gives the answer. Claude thinks again after each tool result within that turn, which is called interleaved thinking.

The widget can group everything up to the response whose `stop_reason` is not `"tool_use"` into one bubble. Throughout the turn, each `response.content` goes back whole, since edited or rebuilt thinking blocks return a 400 error.